**Aren't prompt caches keyed on the prompt text? I can't see why my thinking mode would matter.**

It matters because the Claude API treats thinking settings as part of the cached prompt. Suppose a request to Claude Sonnet 4.6 goes from extended thinking to adaptive thinking, shown here as Python arguments:

```python
# before
thinking={"type": "enabled", "budget_tokens": 10000}

# after
thinking={"type": "adaptive"}
```

Even with identical messages, the first request sent after that edit misses the prompt cache. This is expected behavior during the migration and doesn't mean that caching is broken. Reversing the change has the same effect: restoring the budget on Claude Opus 4.6 or Claude Sonnet 4.6 makes the next request miss the cache as well.